/verify is a built-in Claude Code skill that builds, runs and observes the changes in an application. Delba de Oliveira's July 22, 2026 article on verification loops listed it among the common features and approaches for having Claude check its work. The same list included spec validation, a skill that helps verify each change against a markdown spec in the repo and looks to fix violations.